The leak procedure for the agent identity signing key of self-hosted Claude Managed Agents, the key that signs tokens naming agents, starts right away:

1. Publish a key set that holds only a new key, and clear your web host's cache.
2. Restart every server with the new key, keeping the leaked one out of `published_key_files`.
3. Check that each server logs the new key's ID as `signing_key_id`.
4. Have the owner of each receiving MCP server or gateway fetch or paste the new set now, since receivers accept the leaked key until they get it.
5. Have each owner confirm every instance dropped it, then revoke each session or credential issued for your tokens.